"It's been over two weeks and still no package," reads a note to an online eyewear shop. It contains no question, and the shop's classifier, which calls `claude-haiku-5-5` on the Claude API, filed it as a general complaint.

This is an implicit request: customers often state needs indirectly, and a remark about a long wait might really be a request for order status. The remedy is to put real customer examples of such requests in the prompt, each with its underlying intent:

```text
Ticket: "Still nothing in my mailbox." Intent: Order Status
Ticket: "These frames slide down my nose." Intent: Fit Adjustment
```

For particularly nuanced intents, the prompt should also state what sets each one apart. The shop might explain that fit problems concern comfort while defects concern damage, so that Claude can apply the same distinction to other tickets.